**Q: I've got the re:Invent 2025 long-horizon coding agent running and now I'd like to tinker. What can I tune, like the model, how often it pushes its work, or how long it runs?**

A: The archived Long-Horizon Coding Agent Demo (anthropics/riv2025-long-horizon-coding-agent-demo) has six optional environment variables:

| Variable | Purpose |
|---|---|
| `DEFAULT_MODEL` | Overrides the model ID |
| `PUSH_INTERVAL_SECONDS` | How often commits are pushed (default: 300) |
| `SCREENSHOT_INTERVAL_SECONDS` | Screenshot capture interval |
| `SESSION_DURATION_HOURS` | Maximum session length |
| `CLAUDE_CODE_ENABLE_TELEMETRY` | Set to `1` for OTEL (OpenTelemetry) telemetry |
| `AGENT_OBSERVABILITY_ENABLED` | Set to `true` for AWS Bedrock AgentCore observability |

The two switches take different values: the telemetry variable expects `1`, while the observability variable expects `true`. None of the six is a secret.